**Getting a Claude in Chrome screenshot as a file**

To keep a browser screenshot as an image file and learn where it was stored, a Claude in Chrome screenshot action uses `save_to_disk`. The version matters: the option had no effect until Claude Code 2.1.211 (July 15, 2026), the release in which it started writing the image and returning its path. A second Claude in Chrome change shipped alongside it, which hardened file-upload path validation.